**Background work that survives a handoff or an upgrade in Claude Code**

On macOS, permission grants given to Claude Code's background agents have carried across upgrades since release 2.1.153, which also listed those agents under the name "Claude Code" in Privacy & Security. A second change in that release protected a reply in progress. Sending a session to the background mid-response used to drop the response, and it now carries on in the background session. The command involved is `/bg`.